**Q: What are the rules if my playground entry mentions another company's product, or uses someone else's logo or dataset?**

The pre-flight checklist for anthropics/claude-code-playground (`_template/PREFLIGHT.md`) sets three conditions. First, third-party names, logos, assets, datasets and trademarks may be used only with permission or in a clearly nominative way, that is, simply to refer to the thing itself. Second, every third-party product named in the entry needs its own line in the Third-party notices section of the entry's README, as described in `_template/README.md`. Third, assets must be the repository owners' own or openly licensed, with attribution where it is required. A contributor who isn't sure that a use meets these conditions is told to stop and ask before opening the pull request.